Which Opus model can every Amazon Bedrock customer call on `bedrock-mantle`? Two qualify: Claude Opus 4.8 and Claude Opus 4.7, whose IDs are `anthropic.claude-opus-4-8` and `anthropic.claude-opus-4-7`. The endpoint also serves Claude Opus 5.5 as `anthropic.claude-opus-5-5` and Claude Opus 5 as `anthropic.claude-opus-5`, but these two aren't marked open. Amazon Bedrock sets access criteria model by model, so a developer who wants either of them looks up the conditions on the Amazon Bedrock model access page of the AWS console.